A teammate's work can be undone at commit time by old copies of files left on a kept disk, when a resumed session runs with `--push-outcome-on-release`. Giving every session a new disk is the recommended practice. Separately, sessions and plugin installs may fail where a custom `git` script stands in for git and blocks anything unfamiliar, because what Claude Code passes to git changed in a breaking way. Both points concern the self-hosted runner in Claude Code 2.1.345.